# Code review: typed calls versus raw HTTP in the Anthropic Rust SDK

**Context.** The pull request adds three Claude API calls using the Anthropic Rust SDK (beta): a file upload, a message that uses a beta API feature, and a call to an endpoint with no SDK method. The author sent all three through `client.post()`.

**Comment 1: upload.** The SDK has a method for this, so please use it. Build an `Upload`, send it with `client.files().upload()`, and turn the ID into a document block for the message:

```rust
let upload = Upload::from_bytes("Crabs walk sideways.", "notes.txt").content_type("text/plain");
let file = client.files().upload(upload).await?;
let document = DocumentBlockParam::from_file_id(&file.id);
```

For a file on disk, the first line becomes `Upload::from_path("report.pdf").await?.content_type("application/pdf")`.

**Comment 2: beta message.** This has a typed route too. Three things go together: the call starts at `client.beta()`, the types come from `anthropic::types::beta`, and `add_beta()` states which beta you want.

```rust
let question = BetaMessageParam::user("Hello, Claude");
let params = MessageCreateParams::builder()
    .model(Model::ClaudeOpus5_6)
    .max_tokens(1024)
    .messages([question])
    .add_beta(AnthropicBeta::ContextManagement2025_06_27)
    .build();
let message = client.beta().messages().create(params).await?;
```

**Comment 3: endpoint without a method.** Approved as written. The client's HTTP methods, such as `get()` and `post()`, are the way to call an endpoint that the SDK doesn't cover. With `/v1/widgets` as a stand-in path, the shape is right:

```rust
let body = json!({ "name": "my-widget" });
let widget: Value = client.post("/v1/widgets").json_body(&body).await?;
```

**Outcome.** Changes are requested on the upload and the beta message, and the third call can merge unchanged.